**Is there one switch that turns off prompt caching in Claude Code for every model?**

Yes: set the environment variable `DISABLE_PROMPT_CACHING` to `1`. On macOS, Linux or WSL, do it before launching:

```bash
export DISABLE_PROMPT_CACHING=1
claude
```

This disables prompt caching for all models. Claude Code also has per-model variables, such as `DISABLE_PROMPT_CACHING_OPUS` for the default Opus model and `DISABLE_PROMPT_CACHING_SONNET` for the default Sonnet model, but `DISABLE_PROMPT_CACHING` takes precedence over those per-model settings. With the global switch set to `1`, caching is off everywhere regardless of what the per-model variables say. A variable exported in your shell lasts for that terminal session only.